Yusuf is a freelance developer with a client deadline coming up. He wants Claude Code to keep updating, but he would rather not be on a brand-new release the day it ships.

The `autoUpdatesChannel` setting in Claude Code chooses the release channel, meaning the stream of versions that background auto-updates and the `claude update` command follow. It has two values. `"latest"` follows the most recent release. `"stable"` follows a version that is typically about one week old and skips releases with major regressions, which suits Yusuf:

```json
{
  "autoUpdatesChannel": "stable"
}
```

He has been getting the newest builds because he never set the key, and Claude Code follows `"latest"` when it is unset. One exception applies: Homebrew installs ignore `autoUpdatesChannel`, because there the installed cask determines the channel.